Diego curates Claude Code plugins for a data science group. He lists another team's plugin and wants one extra agent added on top of it. His workaround so far has been copying the plugin and patching the copy after every release.

He can declare the addition in the plugin's entry in `marketplace.json` instead. Under `strict: true`, which is the default for an entry, the plugin's own `.claude-plugin/plugin.json` stays the authority, and Claude Code appends the entry's component fields to it. An `agents` field in the entry is therefore added to what the plugin declares, and `commands`, `skills`, `outputStyles`, and `themes` work the same way.

`hooks` is the exception. For each hook event, the entry's matchers replace the manifest's matchers for that event, so hooks that Diego writes in the entry override the plugin's for the same event instead of adding to them.